A construction-estimating tool has its agent unpack a large archive of blueprints. Midway, the agent decides it picked the wrong archive and ends that job. The folder now holds truncated drawings and an `extract.lock` file that blocks the next run.

In a Claude Managed Agents cloud environment with async tools (beta, header `managed-agents-2026-04-01`), tool calls come from scripts. When the agent ends a script, the server also ends its running command and the background processes that the command started. The command can't clean up, so locks and partly written files can stay behind. The same happens when the server ends a script at the memory limit that a thread's open scripts share.

Put the cleanup at the start of the job: clear stale locks, unpack into a temporary folder, and move the files into place only after the command succeeds.